A `fallbacks` list doesn't always run to its last entry. In server-side fallback, the Claude API beta for retrying refused requests, two cases end the list early and return the refusal. In the first, the requested model or a fallback model refuses with an excluded category, meaning one excluded from server-side fallback. In the second, the API accepted a schema that it can't enforce on a fallback model, so that model and all later entries get no attempt. A structured outputs request with a schema might therefore get no fallback.